# Lecture notes: how information travels inside a Claude Managed Agents workflow run

In Claude Managed Agents, dynamic workflows (beta, header `managed-agents-2026-04-01`) lets an agent write a workflow: a program that runs other agents. One execution is a workflow run, and its named stages are phases. These notes trace four ways that work and information move within a run.

**Outward: fanning out.** The program can run many agents at the same time, which is called fanning out. Take a run with two phases. In the first, "Read the contracts," three agents read concurrently.

**Inward: results return to the program.** When a reader finishes, its result goes to the workflow program. It does not go to the agent that the session runs. The program then decides which agents come next and composes their prompts without outside direction. In the example, it hands the three results to a single agent in the second phase, "Reconcile the findings."

**Around: repetition and choice.** Inside a phase, the program can redo a step and can select its next step according to what an agent returned. A draft, for instance, can be sent back for revision until a review passes or a fixed number of rounds has been spent. In the contract example, the program can repeat a step within the second phase.

**Sideways: files.** Returned results aren't the only link between agents. Each agent has its own session thread, yet all of them work with the same files in the session's sandbox.

Treat the three-readers, one-reconciler layout as an illustration only. The agent writes each workflow for the job at hand, and every workflow has phases and agents of its own.